**What happens when a path loops or changes in Claude Code**

Suppose symlink `a` points to `b` and `b` points back to `a`. No real file sits at the end of that chain, so Claude Code can't tell where the path leads, and the operation is refused by whichever file tool was asked: Read, Edit, or Write. A path can also resolve normally during the permission check and point somewhere else later. For that case, the tool verifies at the moment of opening the file that the path still leads to the approved location.